**URL normalization rules for vault credentials**

Normalization is the step Claude Managed Agents applies when comparing a vault credential's `mcp_server_url` with the URL of an MCP (Model Context Protocol) server, so the match is not byte-exact. It does three things:

- lowercases the scheme and the host,
- strips a default port,
- strips trailing slashes.

As a result, `HTTPS://MCP.Linear.App/mcp/` matches a server declared at `https://mcp.linear.app/mcp`. Normalization does not hide a different path, a different subdomain or a non-default port; those still prevent a match.